A genealogy research agent jots down working notes as it traces family lines. Its developer is about to design a custom note-saving function, with parameter names of his own choosing, for Claude to call.

The Claude API already has a published schema for scratchpad memory: the `memory` tool. It belongs to the Anthropic-schema tools, along with `bash` for shell commands, `text_editor` for editing files, `computer` for controlling a desktop and `browser` for controlling a browser.

These schemas are trained-in. Claude has been optimized on thousands of successful trajectories that use these exact tool signatures. It calls them more reliably, and recovers from errors more gracefully, than it would with a custom tool that does the same thing.

Choosing `memory` does not hand execution to Anthropic. The developer's code still performs each operation requested in a `tool_use` block and returns a `tool_result` block.